**Choosing a certificate authority for sandbox TLS termination**

When the Claude Code sandbox proxy terminates TLS, an experimental feature, there are two choices of certificate authority. One is ephemeral and generated for the session; you get it by passing `{}`. The other is a certificate authority you supply, given as two file paths. Both choices are values of `sandbox.network.tlsTerminate`, whose optional fields are `caCertPath` and `caKeyPath`. With placeholder paths, supplying your own looks like this:

```json
{
  "sandbox": {
    "network": {
      "tlsTerminate": {
        "caCertPath": "/path/to/ca-cert",
        "caKeyPath": "/path/to/ca-key"
      }
    }
  }
}
```